Nadia maintains admin scripts for a crossword-generator company. A scheduled server holds an Admin API key, while she signs in on her own machine and gets an access token. She planned two versions of a startup banner that prints which Anthropic organization the script is about to touch.

One version is enough. The default client in the Python SDK reads an Admin API key from `ANTHROPIC_API_KEY` or an access token from `ANTHROPIC_AUTH_TOKEN`, and the Admin API's organization lookup works with either.

```python
import anthropic

client = anthropic.Anthropic()

organization = client.organization.retrieve()
print(f"Running against {organization.name} ({organization.id})")
```

The call returns the `id` and `name` of the organization that the credential belongs to. If both variables are set, the SDK sends the key, so the banner reflects the key's organization. To test with her `org:admin` token, Nadia unsets `ANTHROPIC_API_KEY` first.